**Q: I live in the UK and bought a Claude plan about a week ago. A friend says I can get the full price back. True?**

Partly. Claude customers in the United Kingdom (UK) and the European Economic Area (EEA) may receive a refund within 14 days of purchase, so a week-old purchase is inside that window. The amount isn't necessarily the full price, though, because these refunds are prorated according to how much you've used the plan. Look in your Claude Settings, where the option may be available. If you paid on Claude for iOS, the charge went through the Apple App Store, and only Apple can review and issue that refund.